**Same argument order in C# as in Go?**

*Our Go service calls `NewToolRunner` with the tools first. I'm rewriting it with the Claude C# SDK and assume it's the same there.*

The order is reversed. In C#, `client.Beta.Messages.ToolRunner` takes the `MessageCreateParams` first and your `BetaRunnableTool` objects as a separate second argument. The tool runner, which is in beta, executes those tools when Claude calls them and keeps the conversation state. You read its messages asynchronously with `await foreach`. Here `getWeatherTool` and `calculateSumTool` are tools defined beforehand:

```csharp
var runner = client.Beta.Messages.ToolRunner(
    new MessageCreateParams
    {
        Model = Model.ClaudeOpus5_6,
        MaxTokens = 1024,
        Messages = [new BetaUserMessageParam { Content = "What's 15 + 27?" }],
    },
    [getWeatherTool, calculateSumTool]
);

await foreach (var message in runner)
{
    Console.WriteLine(message);
}
```